**Being new doesn't guarantee that a session requires approval**

Creation time alone doesn't decide whether a session follows an agent's updated permission policy. In the beta of Claude Managed Agents on Amazon Bedrock, an update that makes calls wait for a person misses new sessions of two kinds: those naming an earlier version of the agent, and those supplying tools in place of the agent's. For the second kind, the agent's tools are replaced, so `{"type": "always_ask"}` must be written again, on the toolset and on every per-tool entry with a different policy, inside the session's tools override.